A game studio's tools programmer adds a pick-several prompt for build platforms to a Model Context Protocol (MCP) server. His schema does not pass the meta-schema proposed by MCP SEP-1330 (created 2025-08-11). Inside `items` he left out `type` and added a `description`.

Both edits break the rule for `UntitledMultiSelectEnumSchema`, the definition for multiple selection from plain values without display names. Its `items` object requires `type`, with the constant value `"string"`, and `enum`, an array of strings with at least one item. It permits no additional properties. The optional `description` belongs on the outer array schema:

```json
{
  "type": "array",
  "description": "Choose the platforms to build",
  "items": {
    "type": "string",
    "enum": ["PC", "Console", "Mobile"]
  }
}
```

An empty `enum` list would fail as well. SEP-1330 is Final and does not reflect later protocol changes, so the current MCP specification decides what his server must send.